Before reporting an error code to Zoom support, a developer should confirm that it is an error at all, because a code of 0 from a Zoom SDK often signals success. Error codes are one of four things a support request should carry; the other three are the version of the SDK in use, attached log files, and a description of how to reproduce the failure. This checklist comes from the file `sdk-logs-troubleshooting.md` in the Zoom plugin for Claude, a partner-built plugin in anthropics/knowledge-work-plugins.